**Q: I want to dump a long project log into a single memory on Amazon Bedrock. How big can it get? And can I start with a blank one?**

The limit is 100 kB, which is exactly 102,400 bytes. It applies to the `content` body parameter of the Claude API's beta Create a Memory endpoint on Amazon Bedrock, which holds the UTF-8 text of the new memory. The cap is stated in bytes, so measure the UTF-8 encoded size of your log and not its character count.

A blank memory is allowed too. Pass an empty string, `""`, as `content` to create an empty memory at the path you choose in the memory store:

```json
{
  "content": "",
  "path": "/projects/foo/notes.md"
}
```